# Troubleshooting: my Claude Code scheduled tasks stopped, or I can't create one

**Applies to:** cloud scheduled tasks in Claude Code (research preview), the saved prompt, repository, and connector configurations that run automatically in the cloud.

## Symptoms

- Tasks that ran before no longer run.
- You are unable to create a new task.

## Check 1: your plan and entry point

The plans that include scheduled tasks are Pro, Max, Ultra, Team, and Enterprise. Tasks are created and managed at claude.ai/code/routines, or by entering `/schedule` in the Claude Code CLI.

## Check 2: the organization toggle (Team and Enterprise)

An Owner of a Team or Enterprise organization can switch scheduled tasks off for every member. The control is the **Scheduled tasks** toggle under **Organization settings > Capabilities > Remote sessions**. Turning it off has two effects at once: existing scheduled tasks stop running, and members can't create new ones. If both symptoms appeared together, and colleagues report the same thing, ask an Owner whether this toggle is off.

## Check 3: your role (Enterprise with custom roles)

The toggle being on may not be enough. When an Enterprise organization manages your access with custom roles, you also need a role that includes the scheduled tasks permission. This is worth checking when teammates can use the feature and you can't. The fix belongs to an Owner, who opens **Organization settings > Roles**, goes to the role's **Remote sessions** section, and adds the permission there.

## What to send your Owner

Name both settings in one message: the **Scheduled tasks** toggle in **Capabilities > Remote sessions**, and, if your Enterprise access comes from a custom role, the scheduled tasks permission in that role's **Remote sessions** section.